**Reference: tool names in the Notra plugin for Claude**

The Claude Marketplace on claude.com carries a plugin called Notra, which can be added to Claude and has the tagline "Track AI search visibility". Its listing names a set of tools, and each name joins a verb to an object. The table below sorts the listed names by object. "GEO" marks the tools that have `geo` in the name.

| Object | Listed tools |
|---|---|
| GEO prompts | `create_geo_prompt`, `delete_geo_prompt` |
| GEO scans | `create_geo_scan` |
| GEO sequences | `create_geo_sequence`, `delete_geo_sequence` |
| GEO competitors | `delete_geo_competitor` |
| GEO content briefs | `approve_geo_content_brief` |
| Brand identity | `generate_brand_identity`, `get_brand_identity`, `delete_brand_identity` |
| Posts | `create_post`, `generate_post`, `delete_post` |
| Projects | `create_project`, `delete_project` |
| Schedules | `create_schedule`, `delete_schedule` |
| Event triggers | `create_event_trigger`, `delete_event_trigger` |
| Skills | `create_skill`, `delete_skill` |
| Integrations | `create_github_integration`, `delete_integration` |
| Chats | `create_chat` |

Several objects have a matching pair of create and delete tools: projects, schedules, event triggers, skills, GEO prompts and GEO sequences. Integrations are named unevenly, since the create tool mentions GitHub (`create_github_integration`) while the delete tool is the general `delete_integration`.

Posts appear with both a `create` verb and a `generate` verb, as `create_post` and `generate_post`, alongside `delete_post`. Brand identity is the other object listed with `generate`, and its three tools use the verbs generate, get and delete. The verb `approve` occurs in `approve_geo_content_brief`.